Carlos, a freelance web developer, uses two Claude Code plugins from the same marketplace, and both rely on a third plugin, `secrets-vault`. The first asks for it like this in its `dependencies` array:

```json
{ "name": "secrets-vault", "version": "^2.0" }
```

The second asks for something different:

```json
{ "name": "secrets-vault", "version": ">=2.1" }
```

He expects to have to pick a version himself. Claude Code combines the constraints for him. When several installed plugins constrain the same dependency and Claude Code installs or updates it from git tags, it looks up the highest tag that satisfies all of their ranges.

With `^2.0` and `>=2.1`, a `2.x` version at or above `2.1.0` satisfies both plugins. A 2.0 release is too old for the second plugin, and a 3.0 release is outside the first plugin's range. Carlos can see the resolved version with `claude plugin list`.